Can an agent built on an older model such as `claude-sonnet-4-6`, `claude-haiku-4-5-20251001`, or `claude-opus-4-5-20251101` run in Claude Managed Agents? It can, because those models are supported alongside newer ones like `claude-opus-5-6`, `claude-sonnet-5-6`, `claude-haiku-5-5`, `claude-fable-5-2`, and `claude-mythos-5-2`. Whichever model you choose, the feature is still a beta, available through Claude Platform on AWS and the Claude API, and the beta header that goes with it is `managed-agents-2026-04-01`.